Files and batches created through a Claude API request stay where the request ran. In a Claude Console organization, that location is always a single workspace, either the default one or another that the organization has added. A developer searching for a file or batch should therefore look in the workspace in which the creating request ran.